An HR coordinator retypes details about incoming staff from one program into another and answers the same basic questions every week. He has never written code and doubts that someone in his position could change any of it.

Anthropic's case study of Jamf lists what that company's HR team did with Claude. Automated new hire data eliminated five years of manual copying and pasting from another software tool. A monthly policy review Skill flags compliance deadlines across regions before they're missed. The team also built an HR virtual agent that deflects Tier 0 inquiries before they hit the service desk. On the coordinator's doubt, the study notes that non-technical employees created many of Jamf's HR use cases, and it calls this a proof point for the program's broader democratization thesis.